`build_demo_agent` is a function in `run_morning_digest.py`, the scheduled-digest script in Anthropic's commerce-agents GitHub repository. It is the piece of the script meant to be replaced. As shipped, the script runs one agent turn over the retail example's mock merchant. A developer adapting it swaps `build_demo_agent` for a `MerchantAgent` that works over the developer's own `MerchantBackend`.